**How do I read a response field that the Anthropic Java SDK has no getter for?**

*I think the Claude API is returning a property that isn't documented, and `Message` has no method for it. Do I have to parse the HTTP body myself?*

No manual parsing is needed. Call `_additionalProperties()` on the response object. It returns a `Map<String, JsonValue>` of the undocumented properties, keyed by name, where `JsonValue` is the SDK's class for an arbitrary JSON value. Here `client` is your `AnthropicClient` and `params` is a `MessageCreateParams`:

```java
import com.anthropic.core.JsonValue;
import java.util.Map;

Map<String, JsonValue> additionalProperties = client
    .messages()
    .create(params)
    ._additionalProperties();

JsonValue secretPropertyValue = additionalProperties.get("secretProperty");
```

Replace `"secretProperty"` with the name of the field you want. The method name starts with an underscore.